The `/validate-data` skill in Anthropic's Data Analyst plugin names five red flags that warrant investigation when reviewing an analysis. They are: any metric that changed by more than 50% period-over-period without an obvious cause; counts or sums that are exact round numbers; rates exactly at 0% or 100%; results that perfectly confirm the hypothesis; and identical values across time periods or segments.